# Questions and Answers About Ketryx for Claude

**Which systems does Ketryx MCP cover?**
Ketryx MCP is the name that Ketryx's Claude marketplace listing uses for its offering. The listing names six systems in the toolchain that it answers compliance questions across: Jira, JAMA, GitHub, TestRail, Polarion, and Azure DevOps.

**A team works in GitHub and Polarion. Are those among the named systems?**
Both are. GitHub and Polarion appear in the listing alongside Jira, JAMA, TestRail, and Azure DevOps.

**What does a user do with it?**
The user asks a compliance question. The listing states that the result is "instant, auditable answers across your entire toolchain," and that Ketryx MCP gives AI tools direct access to the user's unified compliance data.

**How many tools does Ketryx list, and what are they called?**
There are nine. In the order that the marketplace page presents them, they are:

- `find_projects`
- `find_versions`
- `get_kql_filter_context`
- `list_configuration_items`
- `resolve_references`
- `get_item_records`
- `get_items_change_history`
- `hybrid_search_items`
- `get_project_settings`

**Is any tool named after one of the six systems?**
None of the nine tool names contains Jira, JAMA, GitHub, TestRail, Polarion, or Azure DevOps. The names instead use words such as projects, versions, references, items, and settings.